**When is `--force-conflicts` appropriate while switching a self-hosted Claude Managed Agents environment on GKE to `v1beta1`? And can I press on if Helm fails?**

Don't press on: in the third step of the move from the Agent Sandbox `v1alpha1` API to `v1beta1`, you continue only after the sandbox chart's `helm upgrade` succeeds. The flag is for one case, a failure whose only conflict is on `.spec.replicas`. Then repeat the step with the flag added:

```bash
kubectl -n cma delete sandboxwarmpools --all
helm upgrade cma kubernetes/chart --namespace cma -f cma-values.yaml --wait --force-conflicts
kubectl -n cma rollout restart deployment
```

Run it from the top directory of the server's release archive, with that environment's own namespace, Helm release, values files and `--set` options.